An organization on a Claude Team or Enterprise plan that has no identity provider or single sign-on (SSO) can still provision connectors centrally. Admins should know the limit of this route: current membership in the Claude organization is the one thing Claude verifies, and SSO, multi-factor authentication (MFA) and the connector's own sign-in rules go unchecked. Enforcing SSO on the Claude organization remains Anthropic's recommendation even though it isn't required. The option is Claude-issued auth, a beta identity source within Enterprise-managed auth.